The Vanta connector is a plugin listed in the Claude marketplace on claude.com. It lets a user read from and manage their trust management program within Vanta. The set of tools it offers is not the same for everyone: what is available depends on which features the connected organization has enabled and on the permissions that the individual user holds.